To override the model used for dispatching while Claude Code's agent view is already open, a person can work from the input at the bottom of the screen, where new background sessions are described and started. Claude Code v2.1.172 made this possible: typing `/model` there began setting a dispatch model override that is session-scoped. Agent view, launched with `claude agents`, is in research preview.